`client.beta.deployments.create` is the Python SDK method that creates a scheduled deployment in Claude Managed Agents (beta), meaning an agent run on a recurring cron schedule. It takes a name, the agent, the environment ID, the async tools setting, the starting events and the schedule.

```python
deployment = client.beta.deployments.create(
    name="Weekly compliance scan",
    agent=agent.id,
    environment_id=environment.id,
    async_tools={"type": "enabled"},
    initial_events=[
        {
            "type": "user.message",
            "content": [{"type": "text", "text": "Run the weekly compliance scan."}],
        },
    ],
    schedule={
        "type": "cron",
        "expression": "0 20 * * 5",
        "timezone": "America/New_York",
    },
)
```